A URL-based marketplace in Claude Code is a plugin catalog that users add by the address of its file, for example `https://example.com/marketplace.json`. Adding one makes Claude Code download `marketplace.json` and nothing else. Plugin files on the same server aren't retrieved by relative path. As a result, an entry whose `source` is something like `./plugins/my-plugin` refers to a directory that Claude Code never fetched, and installing that plugin fails.